**Reusing Claude Platform tunnel headers in Claude Enterprise**

Copying the bearer token and header values from a Claude Platform integration is the wrong approach for a tunnel in Claude Enterprise, where a tunnel comes with credentials of its own. On the Claude Platform side there is a different precondition: a developer submits a request at https://claude.com/form/mcp-tunnels before trying the feature. That request is needed because research preview is the status of MCP tunnels there.